Two founders run a screenplay-feedback service on the Claude API and have never had an Anthropic account team. They want to offer production companies a plan where requests aren't retained, but they don't know where the paperwork lives.

It lives in Anthropic's Verification Portal. Terms for offering zero data retention (ZDR) to end customers appear under **Platform Zero Data Retention terms** at https://portal.anthropic.com/programs/platform-terms, and the founders should look there for terms that cover their end customers' traffic.

The portal might not show any. A company with an account team then asks that team, and a company without one, like this service, asks the Anthropic sales team at https://claude.com/contact-sales. There are three questions to raise: whether the company can offer ZDR, which terms apply, and how to accept them. Only some companies can offer it, and only on certain models.